**Telling Claude's API which workspace an unscoped key means**

Some API keys aren't tied to one workspace, and PHP code using such a key can state the workspace per call or once per client. The once-per-client route in the Claude API PHP SDK is a middleware, a closure that adds the `anthropic-workspace-id` header to requests:

```php
$client = new Client(requestOptions: ['middleware' => [$workspaceMiddleware]]);
```

The per-call route is the `workspaceID:` argument on each `create()`. Combining them is allowed, and in that case the argument on the call takes priority over the middleware's header.